`/loop` in Claude Code produces turns that happen while the user is not typing. Every firing counts as a full turn in the session where the loop was set up and carries that whole conversation along. If more than an hour has gone by since the last turn, it is also a cache miss, meaning the history is processed again rather than read from the prompt cache. Lydia Hallie's article "Maximizing the value of your Claude Code sessions" recommends starting a fresh session in another terminal and running the loop from there.